**Is there a bundle discount when you call two Claude models from the same app? I assumed that's why multimodel setups come out cheaper.**

The saving comes from how the tokens are distributed. A multimodel strategy on Claude Platform pairs a lower-cost model with a frontier model, meaning a highly capable and more expensive one, and is designed so that the lower-cost model's rate applies to most of the tokens. Picture a support-ticket pipeline in which the cheaper model reads and drafts the great majority of the text, while the frontier model sees only a small share. The bill falls because that large share is charged at the lower rate. When you design such a setup, the number to watch is what fraction of tokens each model ends up handling.